**Reading artifacts from Claude Code cloud sessions**

If your organization uses artifacts, Claude Code cloud sessions can read them with no extra entry in **Allowed domains**, since the content then arrives over the session's connection to Anthropic. Another organization's public artifacts work differently. Claude Code fetches those directly from their host, so an environment whose sessions open them must list `*.frame.claudeusercontent.com`. The same host also belongs in the network allowlist of a self-hosted runner or of the local Claude Code CLI.